Auto-fix, Merge when ready, and auto-archive options for an open pull request are in that pull request's menu in Claude Desktop Code sessions. Users who look for them in a bar above the message box will not find them there after v2.42304.0, released on 2026-10-15 (third-party deployments were excluded at the time). The release moved pull request controls to the session rail's Changes card, right of the conversation.